**I know about bash, web search and the text editor. Is that everything the `tools` array takes?**

The list is longer. The `tools` array of the beta Claude Messages API (`POST /v1/messages`) also accepts these objects:

- `BetaBrowserToolset20260801`, the browser toolset
- `BetaComputerToolset20260801`, the computer toolset
- `BetaAdvisorTool20260301`, the advisor tool
- `BetaToolSearchToolBM25_20251119`, tool search in its BM25 variant
- `BetaToolSearchToolRegex20251119`, tool search in its regex variant
- `BetaMCPToolset`, an MCP toolset
- `BetaWaitTool20261101`, the wait tool

Note that tool search comes as two separate types sharing the version 20251119, that both the browser and computer toolsets are versioned 20260801, and that `BetaMCPToolset` has no date in its name.